Chloé runs operations at a startup and has skimmed past plenty of fine print. When a privacy tool tells her it will steer her toward a lawyer, she assumes the message is only there to cover someone's liability.

The `cold-start-interview` skill of the privacy-legal plugin, from Anthropic's claude-for-legal GitHub repository, presents its notice to non-lawyers differently. Its wording is "This isn't a disclaimer." The skill draws a line between what the plugin is good at, which it lists as research, organization and structure, and licensed legal judgment about the user's specific situation, which it says a tool can't give.

It adds a cost argument: "A few hours of a lawyer's time at the right moment is usually cheaper than the mistake." In practice, Chloé keeps every feature, receives outputs framed as research for attorney review, and meets a pause before legally consequential steps.